One variant, one case and one run of it add up to one record in a hillclimb `state.json` (claude-api skill, schema v2), the file an adapter passes to the `report.html` renderer. That run is called a rep, and its record is a `RepResult`. Whatever the rep earned on each metric is stored as a number under that metric's id, in a map named `scores`:

```ts
scores: { [metric_id]: number }
```

The remaining members (`rep`, `status`, `explanation`, `model`, `perf`, `attachment` and `transcript`) are all marked optional, which leaves `scores` as the single field an adapter always writes.